A security reviewer at an online retailer asks what happens when a request tells the load balancer one thing and the application another. The team's Model Context Protocol (MCP) server currently reads only the JSON body and ignores the labels on top.

SEP-2243 (created 2026-02-04, Final) makes the Streamable HTTP headers `Mcp-Method` and `Mcp-Name` mirrors of the body, and it requires the server to reject these cases with HTTP 400 and error code `-32001`:

- `Mcp-Method: tools/call` sent with `"method": "prompts/get"`
- `Mcp-Name: foo` sent with `"params": {"name": "bar"}`
- no `Mcp-Method` header at all, even though the body is valid

The check stops a gateway and a server from acting on different sources of truth. Servers MAY still accept requests without the headers when negotiating an older protocol version. SEP-2243 is a historical record, so the current MCP specification has the final word.